"We can't use the new compaction beta, so what now?" asks the lead on a wedding-planner assistant running Claude Opus 5.5. Her code shortens months-long chats by summarizing early messages and keeping the latest ones intact. That is keep-tail compaction. On models with preserved thinking, where the Claude API checks each `thinking` block against the history that produced it, the kept turns fail the check, and background summary swaps fail too.

Without `compact-2026-09-04`, she has four choices:

1. Use server-side compaction or context editing where the product can. The API's own versions never count as edits.
2. Switch to simple compaction: send the summary plus the new turn and replay nothing older.
3. Keep her scheme and strip thinking from the retained turns as a deterministic, recorded strip.
4. Keep her scheme and send `drop_block`, which drops the reasoning after the edit point rather than failing the request.